**I want Claude to work with a shell. Do I have to design that tool from nothing, and is there anything to be careful about?**

You don't need to start from a blank page. Claude Platform has a Bash tool, and it comes with a defined schema, so the tool's shape is already specified. It also has a reference implementation that you can use as a starting point for your own code.

As for care, yes. The Bash tool comes with security considerations, and they deserve the same attention as the schema and the reference implementation. Work through them before you put the tool into use, and don't treat a copy of the reference implementation as the end of the job.